On a screen-share call, the IT admin of a furniture wholesaler keeps scrolling through Anthropic's website while a developer from their route-optimization vendor watches. The admin has the link the vendor sent but can't tell where the request goes or which form is the right one.

An end customer, meaning a customer of a vendor building on the Claude API, applies for zero data retention (ZDR) on Covered Models in Anthropic's Verification Portal at https://portal.anthropic.com, starting from the vendor's enrollment link. Inside the portal, the admin looks under **Programs** and fills in the Enterprise Frontier Safeguards application. That form is the correct one even when the wholesaler needs only ZDR, so the developer should name it up front. The person applying has to be an admin of the wholesaler's own Anthropic organization.